Claude Code requires no configuration before first use. A developer has two ways in: sign in to Claude Desktop and open the Code tab, where Claude Code is built in, or install the command-line interface (CLI) and run `claude` in any repository. On either path, one more step remains, which is running the `/init` command once. The terminal route looks like this:

```
curl -fsSL https://claude.ai/install.sh | bash
cd <your-repo>
claude
```

After the session starts, type `/init`.